**From miss reason to repair: acting on Claude API cache diagnostics**

On platforms that offer cache diagnostics, `diagnostics.cache_miss_reason.type` names where a request diverged from its predecessor. To receive it, send a `diagnostics` object on every request, with `previous_message_id` set to `null` at first and to the preceding response's `id` afterwards.

| Reported reason | What it means | Repair |
|---|---|---|
| Model | The switch invalidated tools, system and messages caches | Keep one model for the conversation where possible |
| Tools | Definitions were added, removed or reordered, a full rebuild | Keep the list stable; add or remove with `tool_addition` / `tool_removal` blocks |
| System | The top-level prompt changed | Append a `{"role": "system", "content": "..."}` message |
| Message history | Earlier turns changed | Stop rewriting them |
| `previous_message_not_found` | No comparison; typically the prior request omitted the object, used another workspace or is too old | Fix the chain |
| `unavailable` | No comparison | Draw no conclusion |

A result of `{"cache_miss_reason": null}` means the comparison wasn't ready, so read the next turn.

The tools and system repairs share one idea: move the change out of the top-level request and into a system message inside `messages[]`, after the cached prefix. They are gated separately. Tool blocks need `mid-conversation-tool-changes-2026-07-01` or `inline-tools-2026-09-15` and exclude Claude Sonnet 5, while instruction messages need no beta header on supported models.

A third hatch of this kind changes `effort`, behind `mid-conversation-output-config-2026-07-01`. It covers Claude Fable 5.2 and 5.1, Claude Mythos 5.2 and 5.1, Claude Opus 5.6, 5.5 and 5, Claude Sonnet 5.6 and 5.5, and Claude Haiku 5.5 (thinking on only).